Contribution metrics are a public beta feature of Claude Code analytics for Team and Enterprise organizations. They measure how Claude Code affects engineering velocity by connecting to the organization's GitHub account and tracking code shipping activity with and without Claude Code. GitHub Cloud is required. Console users can't use contribution metrics, and neither can organizations that have zero data retention (ZDR) enabled for Claude Code.